If you want new users to see your own site before they approve a sign-in on Claude's approval page, the beta for signing in with Claude allows it. A request with `idp_hint=claude`, which Claude sends after the person chooses to sign in with Claude while adding your connector, leaves you two choices: redirect to the approval page immediately, or first display a single-button page whose button uses an allowed phrase. People may reach you through a plugin that you didn't publish, meaning a bundle of connectors and tools, so say which product they've landed on. This screen is the optional Continue with Claude page.